**How do I work out how many tokens one Claude Managed Agents session used, going only by its OpenTelemetry traces?**

Sum two span types: `anthropic.model_request`, which is one model call within an agent turn, and `anthropic.session.outcome_evaluation`, which matters if you use outcomes. Group by `anthropic.session.id` to gather one session across requests and traces. The `anthropic.session.turn` spans carry no usage attributes, so they add nothing to the total.

The Claude API emits these spans, so you need a telemetry destination (your backend's OTLP endpoint) registered in the Console. Tracing is in beta. Delivery is at least once, so dedupe on trace ID plus span ID. Unsampled traces or a disabled destination leave gaps, which makes the Usage and Cost API the right place for accounting.